On Windows 11 25H2 (build 26200.9711), a sandboxed command accepted no inbound connection from the LAN or loopback, and could not connect out to any loopback port except the proxy's, according to the README of the Anthropic Sandbox Runtime (srt). This held even though MXC 1.0 accepts a host proxy only with `ingress.default` set to `allow`, plus host loopback allowed when the proxy has no app identity. Neither behavior is guaranteed in MXC's documentation. For srt's experimental MXC backend, closed loopback with a proxy thus rests on measurement alone.